A data platform lead at an asset manager keeps the firm's holdings history in Snowflake, runs other workloads in Databricks, and maintains several systems built in-house. The investment team wants Claude to work with that data as well as with outside vendor feeds.

Anthropic's guide "The AI investment firm" describes two groups of connectors. The first group comes with Anthropic's financial services plugins and reaches data providers such as FactSet, LSEG and Moody's. The second group is the one he needs: other connectors link Claude to Snowflake, Databricks, and the firm's own systems through the Model Context Protocol (MCP). MCP is therefore the route for all three of his cases, including the in-house systems.